**Q: How do I upgrade our Claude Team org to self-serve Enterprise, and can I undo it if we change our minds?**

You can't undo it. This migration is irreversible, so be sure Enterprise suits your organization before you begin. The steps:

1. Open claude.ai/upgrade and click "Get Enterprise plan."
2. Pick "Upgrade an existing organization" and select your Team organization.
3. Add enough seats for every team member. Enterprise organizations require at least 20 seats.
4. Set a per-user spend limit and a starting usage balance for the team as a whole.
5. Check the payment information saved from your Team plan; this migration accepts only credit cards.
6. Look over the order summary and click "Confirm upgrade."